A security researcher launched Claude Code with a `--tools` allowlist. An hour in, she wants a second copy of the conversation to try a different approach while she continues in the first.

The command for copying a conversation is `/fork`, which creates a new background session with its own row in agent view (`claude agents`, in research preview). Her session can't be forked, however. When a session was started with launch flags that the copy wouldn't inherit, such as a `--tools` allowlist or a replaced system prompt, Claude Code tells her so and does not make a partial copy.

A session dispatched from agent view has no such block. Running `/fork` in it works normally, and the copy launches with the same agent definition and appended instructions as the session it came from.